**Q: Our team has an agent built on the OpenAI Agents SDK and we want to port it to Claude. Is there anything that shows how the concepts line up?**

Yes, look for the OpenAI Agents SDK migration recipe. It takes each primitive, meaning each basic building block, of the OpenAI Agents SDK and maps it onto the Claude Agent SDK, and it does so through one worked example. That is the resource for your situation. The other migration steps you may come across, such as uninstalling `@anthropic-ai/claude-code` or `claude-code-sdk`, are for projects moving from the Claude Code SDK, which is the former name of the Claude Agent SDK.